Tokens and settings live apart when Anthropic's `ant` CLI stores a Claude API login. For a profile named `dev`, the tokens go in `credentials/dev.json`, and the settings go in `configs/dev.json`. On a Windows PC both paths sit under `%APPDATA%\Anthropic` by default. A Mac or Linux machine keeps them under `~/.config/anthropic/`, or under `$XDG_CONFIG_HOME/anthropic` if `XDG_CONFIG_HOME` has been set. That parent directory is the one named by the variable `ANTHROPIC_CONFIG_DIR`.